Lead-triage, a skill in Anthropic's Small Business plugin, regards the bare word "pipeline" as an ambiguous trigger. An owner who types it may want deal-stage totals and have no interest in a scored call list. The skill therefore tells Claude to ask which one is wanted before running full scoring, as in this example exchange:

```
User: "how's my pipeline?"
Claude: "Quick pipeline overview (deal stages + total value) or prioritized
         call list for today?"
```